Snyk Security is a plugin listed in the Claude marketplace, at claude.com/marketplace/plugins/snyk-security. Its listing describes it with the line "Easily find and fix security issues in your applications leveraging Snyk platform capabilities." By that account, the plugin draws on the Snyk platform for its security work, which covers both locating problems in an application and fixing them.